**Claude Code won't launch and names a managed source**

If Claude Code refuses to start and its error points at one of your organization's managed sources, check whether that source yields a JSON object. A `managed-settings.json` or drop-in file fails with broken JSON or a non-object top level. On macOS, an MDM plist fails when `plutil` calls it malformed or it converts to something other than an object. An HKLM `Settings` registry value fails when it is empty, not a string, or holds no JSON object. Launch is blocked even if a second admin source is valid, because a present source can't be parsed.